An online cooking-class platform needs two camera buttons. One should flip the camera on or off, and the other should always turn it on regardless of its current state. Sofia, the developer, is working in React with `@zoom/videosdk-react`.

The `useVideoState()` hook manages video capture state and returns three things: `isVideoOn`, `toggleVideo` and `setVideo`. According to the Zoom plugin's React Hooks reference, `toggleVideo` switches video on or off, while `setVideo` sets the state explicitly. Both accept an `fps` option.

```tsx
const { isVideoOn, toggleVideo, setVideo } = useVideoState();

<button onClick={() => toggleVideo({ fps: 30 })}>
  {isVideoOn ? 'Turn Off Video' : 'Turn On Video'}
</button>

<button onClick={() => setVideo(true, { fps: 15 })}>
  Enable Video
</button>
```

Sofia's flip button uses `toggleVideo` and labels itself from `isVideoOn`; her always-on button passes `true` to `setVideo`.